**I'm designing a log table for scheduled agent triggers. What fields does a Managed Agents run record have?**

In Claude Managed Agents (beta header `managed-agents-2026-04-01`), each trigger attempt of a deployment writes a deployment run object. A failed one looks like this:

```json
{
  "type": "deployment_run",
  "id": "drun_01abc124",
  "deployment_id": "depl_01xyz",
  "trigger_context": { "type": "schedule", "scheduled_at": "2026-05-09T00:00:00Z" },
  "session_id": null,
  "error": { "type": "environment_archived_error", "message": "environment `env_01abc` is archived" },
  "agent": { "type": "agent", "id": "agent_01ghi789", "version": 3 },
  "created_at": "2026-05-09T00:00:01Z"
}
```

`id` identifies the run and `deployment_id` its deployment. `trigger_context` describes the trigger, here a schedule with its `scheduled_at` time. `agent` holds the agent's `type`, `id` and `version`, and `created_at` is the record's timestamp. Make the `session_id` column nullable, since a successful run carries the created session's ID and a failed run has `null` there plus an `error`.